A retired electrician has his new handheld maker kit on the bench and Claude Code open on his laptop. He has heard there is an add-on that sets the kit up, and he wants the exact line to type.

For the Code-with-Claude Makers Cardputer kit, that add-on is Anthropic's cwc-makers plugin. He installs it in Claude Code with one command:

```
/plugin install cwc-makers@claude-plugins-official
```

The part before the `@` is the plugin's name, and the part after it is the marketplace it comes from, `claude-plugins-official`. Anthropic's repository for that marketplace warns users to make sure they trust a plugin before installing, updating or using it. Once cwc-makers is installed, he plugs in his M5Stack Cardputer-Adv over USB-C and types `/maker-setup`.